**Q: Which scope and permissions does the Discord bot for Claude Code need when I add it to my server?**

For the Claude Code Discord channel (a research preview plugin that pushes messages into a running session), you invite the bot with a generated URL. In the Discord Developer Portal, go to **OAuth2 > URL Generator**, select the `bot` scope, and enable these seven permissions:

* View Channels
* Send Messages
* Send Messages in Threads
* Create Public Threads
* Read Message History
* Attach Files
* Add Reactions

Open the generated URL to add the bot to your server. Separately from these permissions, the bot also needs **Message Content Intent** enabled under **Privileged Gateway Intents** in its settings.